**Q: How do I turn off attribution on commits and PRs in Claude Code? Any catch?**

Claude Code 2.1.281 added a switch in `settings.json` that hides all commit and pull request attribution:

```json
{
  "attribution": false
}
```

The catch is compatibility with older versions. An older Claude Code CLI skips a settings file that holds `"attribution": false`, so the file as a whole is passed over. If a settings file is shared across versions, for example by teammates who have not all updated, keep the object form of `attribution` in that file instead of the `false` value.